**As an editor, I log footage in shot lists. Does the VideoDB connector for Claude help with that kind of organizing?**

Yes, organizing footage is one of the capabilities on the VideoDB connector's Claude marketplace listing. It creates shot lists with fields such as location, shot size, subjects and activities. Those four are given as examples of fields. The connector also finds relevant footage across your VideoDB library, so the work isn't confined to one video: you can have Claude build a shot list and also look through the library for material that fits what you need.